**On-call handover: a chat service that calls Claude through `bedrock-mantle`**

This note is for the engineer taking over a service that uses Claude in Amazon Bedrock, the Messages API served on Amazon Bedrock's `bedrock-mantle` endpoint.

*Where to look first.* Logs go to two AWS services, CloudWatch and CloudTrail. Our retention follows Anthropic's recommendation of at least 30 days of activity logs on a rolling basis, which is enough history to study usage patterns and investigate potential issues. Do not shorten it below that.

*If traffic grows.* The default quota is 2 million input tokens per minute (TPM). A request for more needs no additional Anthropic approval as long as it stays within 5 million input TPM and 500,000 output TPM. Requests per minute (RPM) are a separate limit, enforced by AWS on the Bedrock side, and AWS Support makes adjustments to it.

*If calls fail.* Fallback on this endpoint has to come from our own code. Server-side fallback, which uses the `fallbacks` parameter, is not supported on `bedrock-mantle`, so the service implements the client-side fallback pattern. Adding `fallbacks` to a request is not a fix during an incident.

*When to escalate.* Contact AWS Support or the AWS account team. Before opening the case, collect two things:

1. The AWS account ID.
2. The `request-id` from every failed API response being reported.

*If someone asks how request data is handled.* Amazon Bedrock governs data handling for this service, and AWS describes it under "Data protection in Amazon Bedrock".